**When do I actually need to link a cloud account to my Anthropic organization?**

Three situations call for Claude Platform's linked cloud accounts, which are cloud accounts you've proved you administer:

1. You use Claude through AWS, Google Cloud, or Microsoft Azure, and you want an Anthropic program, such as the Cyber Verification Program, to apply there.
2. You begin using Claude in an additional AWS account, Google Cloud project, or Azure subscription, and it needs the same programs.
3. You send user profile IDs from Claude Models on Google Cloud (Google managed) or from Amazon Bedrock.

For example, a team that linked one AWS account and then starts calling Claude from a second one links the second account too if it needs the same programs.